**Q: How can a slash command catch conflicting settings and let the user decide what happens next?**

The Validation Loop, an advanced pattern in the interactive-commands reference of the plugin-dev plugin's command-development skill, handles this. Its example Claude Code command declares `allowed-tools: AskUserQuestion, Bash` and first collects settings with AskUserQuestion, the tool that asks the user to choose among options. It then checks that required dependencies are available, that the settings are compatible with each other and that no conflicts are detected. If validation fails, it shows the validation errors and asks again:

```markdown
Question: "Configuration has issues. What would you like to do?"
Header: "Next step"
Options:
  - Fix (Adjust settings to resolve issues)
  - Override (Proceed despite warnings)
  - Cancel (Abort setup)
```

Based on the answer, the command retries, proceeds or exits.